A fix is ready for a hotel housekeeping coordinator on `claude-sonnet-5-5`, whose code had been altering earlier content and triggering "bound to a different conversation" errors. The same deploy includes tidier instructions and a revised tool list, and it would reach shift-long chats already in progress.

Those running chats shouldn't receive the revisions. With preserved thinking on the Claude API, a prefix check compares each thinking block with the content before it, and the 400 error can name `system` or `tools` as what changed. Swapping either one mid-conversation is itself a change.

As part of making the integration append-only, the developer keeps sending each running conversation the `system` and `tools` from its last successful request, for example by saving both with the chat. Anything staff need to learn mid-shift is sent as an update at the end rather than as an edit.